**Going back to an earlier turn in an agent conversation**

Students on Olivia's tutoring platform often realize, several messages in, that they described the problem wrongly. The platform runs on the Claude Agent SDK for TypeScript, and her "go back" button currently opens a new session and pastes in the earlier messages by hand.

Version 0.3.186 added the `rewind_conversation` control request, which rewinds a conversation to a previous point. A control request is a command that manages the session rather than a chat message. The release gave `rewind_conversation` durable resume anchor support as well.

Olivia connects her button to `rewind_conversation`, so the existing conversation returns to the point that the student chose and her copy-and-paste code is no longer needed. The request is available in version 0.3.186 and later of the SDK.